**Q: I'm looking at Anthropic's `pdf` skill, and I assume form filling is in REFERENCE.md with the other advanced material. Is that right?**

No, forms have a file of their own. The `SKILL.md` of the `pdf` skill in the anthropics/skills GitHub repository tells Claude that if it needs to fill out a PDF form, it should read FORMS.md and follow the instructions there.

REFERENCE.md has a different job: it is where `SKILL.md` points for advanced features, JavaScript libraries and detailed examples. The `SKILL.md` file itself is titled "PDF Processing Guide" and covers essential PDF processing operations using Python libraries and command-line tools. So everyday operations are in `SKILL.md`, advanced and JavaScript material is in REFERENCE.md, and form filling is in FORMS.md.